### `fromArray()` on `StructuredOutputModel` in the Anthropic PHP SDK

`fromArray()` on a `StructuredOutputModel`, one of the structured output helpers in the Anthropic PHP SDK (anthropic-sdk-php), was changed in version 1.21.0, released on 2026-12-14. From that version, it looked up a property's class only when the property's value was an array. Earlier versions looked up the class of every property that had a value, so PHP's autoloaders were asked for built-in type names such as `string`. The release listed the change as a performance improvement to the helpers.